What order should a page layout expect from a Claude API stream that includes a reasoning summary? In Anthropic's Python example, which calls Claude Opus 5.6 with `display` set to `"summarized"` and labels every block by type, the summary prints first and the answer second. The layout also has to cope with the summary being absent, since Claude can skip thinking and open with the answer. When both blocks are present, the labels read `[thinking]` and then `[text]`.